**Review comments on a Claude Enterprise custom role rollout plan**

The plan below was drafted for members whose role is set to "Custom" on an Enterprise plan. Each quoted line is followed by the reviewer's comment.

> "Setting developers' role to Always ask guarantees a confirmation in every Claude Code session."

Not in every case. Claude Code combines Managed Settings policies with connector permissions by taking the most restrictive, so a prompt-free call needs both to allow it. However, in Claude Code sessions in Claude Desktop that run locally or over SSH, a role's "Always ask" adds no confirmation. Unless the organization-wide tool policy is also "Always ask," Claude Code's permission mode and saved rules decide.

> "Role connector permissions will cover everything members connect, including our third-party Cowork deployment."

They cover only connectors added under Organization settings > Connectors. Connectors that members run locally on their own machines are outside their reach, and so is Claude Cowork on a third-party platform, where MDM is the control to use.

> "Members will tell support whether the policy or their role restricted a tool."

They can't. The message reads the same for a limit from the organization-wide policy, a role grant, or both. Support should compare the policy with the member's role grants.

> "A restricted second role will lower effort limits and remove Haiku."

Adding a role does neither. Model access is additive across roles, the effort limit is the highest cap any role allows, and Haiku models always remain available. The plan should also note that turning on the model router (beta) overrides model access and effort limits for Haiku 5.5, Sonnet 5.5, and Opus 5.5 in the unified Claude experience for members who have Auto.